**Workspace and channel pages in Claude Tag admin settings**

Claude Tag, which runs `@Claude` in Slack, gives every workspace and channel a page of its own. Each page carries two controls: an enable switch that turns Claude on or off there, and a **Claude Tag version** setting. To open one, visit `claude.ai/admin-settings/claude-tag`, go to the **Channels** tab under **Claude's access**, and select the workspace or channel. Channels can be found by searching for their name. On the Team plan, one switch on the **Slack** page normally takes the place of both controls.